**What does an EFS request on Google Cloud look like in Python?**

Install the Anthropic Python SDK's Google Cloud support first, then use the `AnthropicVertex` client. For Enterprise Frontier Safeguards (EFS, beta) on Claude Models on Google Cloud (Google managed), supply your project ID and an endpoint in a region where you saved a bucket, such as `us`:

```python
from anthropic import AnthropicVertex

project_id = "my-project"
profile_id = "uprof_011CZkZCu8hGbp5mYRQgUmz9"

client = AnthropicVertex(project_id=project_id, region="us")

message = client.messages.create(
    model="claude-fable-5-2",
    max_tokens=256,
    messages=[{"role": "user", "content": "Hello"}],
    user_profile_id=profile_id,
)

print(message)
```

The EFS-specific piece is `user_profile_id`, the ID of the end customer's user profile. The SDK sends it as the `anthropic-user-profile-id` header. Confirm that the profile's EFS status is `active` beforehand, and treat your first request as a test.